The Claude Plugins API is available to Claude Enterprise organizations and to no others. That limit covers Validate Plugin Marketplace Archive, the endpoint that checks whether a zipped plugin marketplace would synchronize into claude.ai. Two groups are explicitly excluded: Claude Platform (Claude Console) organizations, and organizations that have HIPAA readiness enabled.